**Where do questions about restricted models and access programs go?**

*We hold an access program grant and use a limited-availability model. As we move from Claude Enterprise to Claude Desktop on our cloud provider, is there one place that handles all of this?*

There are two, depending on the topic. The Verification Portal handles applications and linked cloud accounts. If you hold an access program grant, that is where you link the cloud account that will run inference, and you should allow for the lead time.

Your Anthropic account team handles limited-availability models and grants. If your cloud provider doesn't support an access program yet, keep Claude Enterprise seats for that work instead of closing the organization.